Who is behind a given connector request? A GET to /v1/organizations/connector_requests/{directory_connector_id}/requesters answers that with a page of `anthropic.BetaConnectorRequestRequester` values, and the directory connector ID selects which request is examined. The Anthropic Go SDK places this beta call in a `Requesters` sub-resource of the organization's connector requests, under the name `ConnectorRequests.Requesters.List`:

```go
client.Beta.Organization.ConnectorRequests.Requesters.List(ctx context.Context, directoryConnectorID string, params anthropic.BetaOrganizationConnectorRequestRequesterListParams) (*pagination.PageCursor[anthropic.BetaConnectorRequestRequester], error)
```